Sending 30,000 bird-sighting notes to Claude one by one, a wildlife survey app's developer watches a loop wait for each reply before it starts the next call. Nobody reads the cleaned-up notes until the quarterly report, so the instant replies bring no benefit, and the bill is higher than the team would like.

The Message Batches API on Claude Platform replaces that loop. The developer submits many Messages API requests together as one batch, and the system processes them asynchronously, meaning in the background with no immediate response. Compared with sending requests one at a time, this cuts costs by 50 percent and increases throughput. The price of the discount is waiting: most batches finish in less than 1 hour, and a batch expires if processing does not complete within 24 hours.